**Q: I've seen research reports that are walls of text and others that dump all the graphics in an appendix. How does the initiating-coverage skill want charts spaced out?**

They are spread through the text. The chart integration strategy in Task 5 (Report Assembly) of the initiating-coverage skill, in Anthropic's financial-services repository, calls for one chart every 200-300 words. Each chart goes immediately after the paragraph that discusses its topic. Company 101, the part of the report on pages 6-17 that holds the company and industry background from the Task 1 research, should have 8-12 charts interspersed. The skill describes the intended result as "Dense, visually rich pages (60-80% coverage)". The charts themselves come from Task 4, the skill's chart stage.